**`text_content` in an f-string: inline file text for Claude (Python)**

In this Python SDK pattern, `text_content` holds a local file's contents and is interpolated into a user `text` block. The Claude Messages API receives ordinary text, so no `file_id` is involved. The final loop prints only the response blocks whose type is `text`.

```python
client = anthropic.Anthropic()

with open("document.txt") as f:
    text_content = f.read()

response = client.messages.create(
    model="claude-opus-5-6",
    max_tokens=1024,
    messages=[
        {
            "role": "user",
            "content": [
                {
                    "type": "text",
                    "text": f"""Here's the document content:

{text_content}

Please summarize this document.""",
                }
            ],
        }
    ],
)

for block in response.content:
    if block.type == "text":
        print(block.text)
```